Moving from theory to practice in a safe environment, and getting structured feedback to accelerate skill mastery, are benefits that a user is said to get "all without leaving the chat" with Claude. The promise is made in the Claude marketplace listing for the Coursera connector, the integration that brings an organization's Coursera catalog into Claude conversations.